# Which value is bad? Reading the start of a Claude Code header error

Claude Code blocks a request when a header value contains a character that HTTP headers can't carry. The opening words of the message depend on where the value came from, so they tell you where to look.

| Message begins with | Where the bad value came from |
| :- | :- |
| `Invalid auth token · Fix external auth token` | The bearer token in `ANTHROPIC_AUTH_TOKEN` or `CLAUDE_CODE_OAUTH_TOKEN` |
| `Invalid ANTHROPIC_CUSTOM_HEADERS · Fix the environment variable` | A header name or value that you set in `ANTHROPIC_CUSTOM_HEADERS` |
| `Invalid request header from the environment · Fix the environment variable` | Another environment variable that Claude Code copies into a header, such as `CLAUDE_AGENT_SDK_CLIENT_APP` |

For custom headers, the description counts the faulty `Name: Value` pair, as in `distinct header 2 of 3 parsed from ANTHROPIC_CUSTOM_HEADERS`, and repeats neither its name nor its value. Rewrite that pair, keeping one pair per line. For the third message, the description names the variable to fix.

Three credential sources are reported under other messages:

* **`ANTHROPIC_API_KEY`**: a key caught by the header check appears as `Invalid API key`, followed by the same kind of trailing description.
* **A saved `/login` credential**: a bad one appears as `Not logged in`. Run `/login` to save a fresh credential.
* **`apiKeyHelper`**: this setting holds a command that Claude Code runs to obtain a key. Its output never reaches the header check, because Claude Code validates it when the script runs. Output that a header can't carry fails with `Your apiKeyHelper script is failing`.